A ski-resort lift-pass system gets a full bug hunt from Claude Opus 5.5 before each season, and the developer must pick one of three effort levels for the job. Effort trades cost for intelligence, and the steps between levels are uneven.

On Anthropic's internal defect-search benchmark (130 planted defects, ten runs per configuration on Claude Managed Agents), Claude Opus 5.5 working alone produced these means, where F1 combines defects found with the accuracy of the reports:

- `high`: F1 0.850, $236 USD per run
- `medium`: F1 0.827, $200 USD per run
- `low`: F1 0.489, $38 USD per run

Moving from `high` to `medium` saved 15% and gave up 2.3 points. Going down to `low` cut the price sharply, but the score collapsed. For this kind of search on Claude Opus 5.5, the realistic choice lies between `medium` and `high`.